**Decision guide: a sandboxed command cannot read a tool in your Windows profile (srt)**

The profile read grant in the Windows alpha of the Anthropic Sandbox Runtime (srt) lets sandboxed commands read listed tool directories in your user profile. When something there is unreadable, work through these questions.

**Is it in a new directory that the list does not name?** Such a directory is never readable through the grant. Running the grant again changes nothing unless you add the path with `--include`.

**Did it appear directly in a directory whose children are granted one by one?** Examples are a tool installed under `%LOCALAPPDATA%\Programs` after the grant, an updated `node.exe` in `Programs\nodejs`, or a new shim in `%LOCALAPPDATA%\pnpm`. Close every sandbox session, then run `/sandbox install`, `windows-install`, `grantWindowsProfileRead()` or:

```
srt-win profile grant
```

Restarting a session is not enough. `initialize()` re-runs the grant only when its state is outdated or incomplete, and a grant that merely misses new items still reads as current. Items created inside a directory granted whole, by contrast, are readable immediately and need no refresh.

**Is it reached through a link?** Junctions, symbolic links and cloud-only placeholder directories are skipped and reported, with nothing written through them. Only a listed directory that is itself a link into the profile (`.cargo` to `dotfiles\.cargo`) has its target granted, with its exclusions still denied. For a linked `.gitconfig` or `.cargo\config.toml`, add the target:

```
srt-win profile grant --include <path>
```

**How long will it take?** The first run places an entry on every file under the granted directories and on the excluded ones, which can mean minutes on a large profile, and none of your other sessions can start meanwhile. A refresh reads one access list per recorded path and writes only the differences.